An online language school wants Claude to write a full-year Portuguese syllabus with every lesson spelled out. The output is far longer than one request allows, and the developer wants her own code, not a library helper, to decide when each follow-up call goes out.

Resumable Messages, a beta feature of the Claude API, lets one assistant turn span several requests, and it can be driven by hand. She sends a first request that enables the feature, using the beta header `resumption-2026-10-08` and `"resumption": {"type": "enabled"}`. When a response pauses, it carries a resumption token. She sends that token back with the complete blocks so that Claude continues where it stopped, and does the same for each paused response until the turn ends. The API bills every one of those requests. Teams that prefer less code can let the SDK resume automatically instead.